**`npm install @anthropic-ai/sdk@latest` and OpenTelemetry**

`npm install @anthropic-ai/sdk@latest` puts the newest Anthropic TypeScript SDK in a project, whether as a fresh install or as an upgrade, and it opens OpenTelemetry tracing setup.

```bash
npm install @anthropic-ai/sdk@latest
```

Applications that don't use the OpenTelemetry SDK yet follow it with four more packages, which bring in that SDK with a console exporter for printing spans:

```bash
npm install @opentelemetry/api @opentelemetry/sdk-trace @opentelemetry/context-async-hooks @opentelemetry/core
```